Error handling around a streamed Claude request in Rust has to cover failures that come after the first events, not just a failure to open the stream. When the API reports an error partway through, the Claude API Rust SDK surfaces it as `anthropic::StreamError::Event`, and that error offers `kind()` for inspection. The stream in question is one opened with `client.messages().create_stream(params)` and read with `stream.try_next().await?`. No automatic retry follows, since the SDK does not retry a stream that has already started.